`configs` and `default_config` are the two settings keys of the built-in toolset, `agent_toolset_20260401`, in Claude Managed Agents (beta). `default_config` carries the toolset's default permission policy, here `auto`. `configs` is an array of hashes, each of which picks one tool by `name` and switches it with `enabled`. The Ruby hash below, which belongs in an agent's `tools` array, turns off both `web_fetch` and `web_search`.

```ruby
{
  type: "agent_toolset_20260401",
  default_config: {permission_policy: {type: "auto"}},
  configs: [
    {name: "web_fetch", enabled: false},
    {name: "web_search", enabled: false}
  ]
}
```